A farming-advice messaging service will launch in twelve languages, and its developer has budget for native-speaker review in only three. He needs a basis for deciding where to look hardest.

Anthropic's Global-MMLU table for Claude offers one. Global-MMLU extends the MMLU test set to 42 languages, and each score is a percentage of the same model's English score, measured with adaptive thinking at `max` effort. Yoruba, Swahili and Bengali sit at the bottom of the reported languages:

| Language | Claude Haiku 5.5 | Claude Sonnet 5.6 |
| --- | --- | --- |
| Yoruba | 87.0% | 95.0% |
| Swahili | 94.0% | 97.7% |
| Bengali | 95.4% | 98.0% |

If his launch list includes these three, they are the benchmarked languages furthest from English performance for both models, which makes them reasonable first candidates for review. Languages outside the table need his own testing too.